**Dimension fields in Get Messages Usage Report results**

Each result item from the legacy Get Messages Usage Report endpoint of the Claude API carries nine dimension fields: `account_id`, `api_key_id`, `context_window`, `inference_geo`, `model`, `service_account_id`, `service_tier`, `speed` and `workspace_id`. A field is `null` when the request does not group by it with `group_by[]`. Sample values:

```json
"context_window": "0-200k",
"inference_geo": "global",
"model": "claude-opus-5-5",
"service_tier": "standard",
"speed": "standard"
```

The four ID fields can be `null` even when grouped: when no user account, API key or service account made the request, or for the default workspace. New integrations should use `GET /v1/organizations/analytics/usage`.